**`upstreams` (Claude apps gateway)**

`upstreams` is the required section of the Claude apps gateway's `gateway.yaml` that sets where inference goes. The supported destinations are Anthropic, Amazon Bedrock, Claude Platform on AWS, Claude Models on Google Cloud (Anthropic managed), Google Cloud's Agent Platform, and Microsoft Foundry. It is one of five sections that every configuration file needs, together with `listen`, `oidc`, `session` and `store`.